Which Claude API thinking setting is restricted to Claude 4.6 and earlier models plus Claude Mythos Preview? The same one that a prompt cache warm-up is unable to include. Even on a model from that group, a request that asks for zero output tokens through `max_tokens: 0` is refused as an `invalid_request_error` when it has this setting. It is the extended thinking switch, a `thinking.type` of `"enabled"`, and it is distinct from adaptive thinking.